To estimate how much context a set of packaged capabilities will use on Claude Platform, a developer can add up three amounts. Count roughly 100 tokens for every installed Agent Skill, since its frontmatter `name` and `description` are always present from startup. Add under 5k tokens for a Skill that gets triggered, which covers its `SKILL.md` body. Add nothing for bundled files until Claude accesses them. These amounts belong to Level 1 (metadata), Level 2 (instructions) and Level 3+ (resources), the loading levels of Agent Skills.